# Code Review: Options for an Unattended Nightly Job

The change below configures the Python Agent SDK for a job that runs overnight with nobody watching. `approve_everything` is the author's permission callback, which allows any call it receives.

```python
options = ClaudeAgentOptions(
    can_use_tool=approve_everything,
    ask_when_auto_mode_cannot_check=True,
    user="nightly",
    max_thinking_tokens=8000,
    client_app="my-app/1.0.0",
)
```

**`ask_when_auto_mode_cannot_check`: remove it.** When auto mode's safety check isn't available, this flag sends tool calls to `can_use_tool` instead of denying them, and calls that the callback allows run unchecked. It should be on only if a person answers, so keep the default, `False`. It wouldn't end all denials anyway: Claude Code denies some calls itself, such as when the check times out, and denies all of them if the session loads any custom auto mode block rule. It requires Python Agent SDK 0.2.194 and Claude Code v2.1.339 or later.

**`user`: check your expectations.** On POSIX platforms the subprocess runs as this OS account, but it keeps the parent process's groups and environment, including `HOME`, and runs in `cwd`.

**`max_thinking_tokens`: deprecated.** Switch to `thinking`, a `ThinkingConfig`, which takes precedence over it. The `effort` option sets the effort level for thinking depth.

**`client_app`: fine.** It identifies the app in the User-Agent header and needs SDK 0.2.181 or later.

**Missing: `verbatim_prompts=True`.** The job pastes log text into its prompts, which is content the end user didn't type. The flag delivers every prompt as written by sending each user message with `client_composed` set to `True`, overwriting any value you set. For per-turn control, leave it off and mark individual streamed messages with `"client_composed": True`. It needs SDK 0.2.158 or later and Claude Code v2.1.248 or later, which the bundled CLI satisfies.